**What ten million cached tokens cost on one model**

Reading ten million tokens from the prompt cache costs $1.00 USD at $0.10 per million tokens, where the earlier rate of $0.20 gave $2.00. That drop, from 0.1x to 0.05x of the base input price, took effect on October 7, 2026 for Claude Sonnet 5.5. Cache writes and all other prices did not move. Because the price of a cache read varies from model to model, this arithmetic should not be carried over to other Claude models.